**Some of our repository-wide prompts to Claude Opus 5.5 run to 300k input tokens. Do those get billed differently from small ones in fast mode?**

They use the same fast mode rates. Fast mode, requested with `speed: "fast"` for up to 2.5x higher output tokens per second, is priced as a multiplier on a model's standard rates, and that pricing covers the full context window, including requests over 200k input tokens. For Claude Opus 5.5 it is $8 USD per million input tokens and $40 USD per million output tokens, so 300k input tokens come to $2.40 at the listed rate. Prompt caching multipliers and the data residency multiplier still apply on top of the fast mode price, so factor them in where you use those features.